**Q: Which Zoom WebSocket event signals that a cloud recording has begun, and how do I tell the recording's start from the meeting's start?**

The event is `recording.started`, triggered when cloud recording starts. The WebSockets event reference in the partner-built Zoom plugin for Claude shows this sample:

```json
{
  "event": "recording.started",
  "payload": {
    "account_id": "abcD3ojkdbjfg",
    "object": {
      "id": 1234567890,
      "uuid": "abcdefgh-1234-5678-abcd-1234567890ab",
      "host_id": "xyz789",
      "topic": "Weekly Team Sync",
      "start_time": "2024-01-25T10:00:00Z",
      "recording_start": "2024-01-25T10:01:00Z"
    }
  }
}
```

The sample's `payload.object` has `id`, `uuid`, `host_id`, `topic`, `start_time` and `recording_start`. The two times are separate fields, and in the sample `recording_start` is one minute later than `start_time`.